**I have a rule in my self-hosted Agent Proxy request hook that looks at a query parameter. Is parsing the query string and comparing the value enough?**

Not by itself, because servers read some queries differently. When a rule in the hook, the executable named `request`, checks the query, block these before you parse it:

- a query with a raw `#` or `;`
- a query with a byte above `0x7F`
- a query with a broken percent escape

Since your rule checks a specific parameter, also block any query that repeats that parameter. For a rule on `service`, that means blocking a query where `service` appears twice. To block, exit with code 2, and the self-hosted Agent Proxy gives the session a 403.